Marta maintains a skill that her company's Go service created through the Claude API months ago. The instructions have changed, and her plan so far is to delete the whole thing and create it again. What she really wants is to add a fresh revision under the ID she already has.

The Anthropic Go SDK (anthropic-sdk-go) covers this with `client.Skills.Versions.New`, which creates a new version of an existing skill. After the context, it takes the skill's ID as a string and then an `anthropic.SkillVersionNewParams` value. It sends POST /v1/skills/{skill_id}/versions.

```go
// client is the SDK client, ctx is a context.Context,
// and params is an anthropic.SkillVersionNewParams.
version, err := client.Skills.Versions.New(ctx, skillID, params)
if err != nil {
	return err
}
```

The return pair is `(*anthropic.SkillVersion, error)`, so on success `version` points to the newly created `anthropic.SkillVersion`.